A librarian at a community college has been asked to develop Claude workshops for faculty, with no budget for purchased materials. She has been piecing together tips from colleagues and would prefer something with research behind it that she can keep current.

Anthropic's AI Fluency framework and courseware are freely available, and organizations building Claude training can use them to ground their programs in Anthropic's research on how people get better at working with Claude. That research comes from the AI Fluency Index, which tracks fluency patterns monthly. Anthropic plans to keep publishing what it learns as the products evolve and the dataset grows.

She can build her workshops on the framework and courseware, then sign up for the AI Fluency newsletter to be notified about new research on AI fluency.